When users compare connectors for Claude, some come with skills and others are MCP-only. Anthropic argues that the first kind has the edge, because pairing skills with the connector gets users to value sooner and rounds out the MCP integration. This claim opens the "Distribution and sharing" chapter of Anthropic's "The Complete Guide to Building Skills for Claude."